`find_sessions` and `watch_sessions` are the two session tools in the LogRocket plugin for Claude Code. `find_sessions` filters sessions by any of four criteria: user, URL, timeframe or events. `watch_sessions` examines the details of specific sessions and the user behavior in them. The first narrows the set of sessions, and the second looks closely at particular ones.